Six months ago, a recruiting platform's security team approved the bundle of instructions and scripts that Claude uses to draft interview schedules. A developer now has a revision that adds a new helper script, and she assumes the earlier approval still covers it.

It does not. The bundle is an Agent Skill, a directory built around a `SKILL.md` file, and every update to a production Skill should be treated as a new deployment. Two gates apply before promotion.

First comes a full security review, which includes reading all content in the Skill directory and running its scripts in a sandboxed environment to confirm they match the stated purpose. Authors should not review their own Skills. Second, the full evaluation suite runs against the new version. Until both are done, production requests to the Claude API stay pinned to the existing `version`.